**Claude Security: free usage credit offer**

Claude Security, Anthropic's product for finding vulnerabilities in code, came with a credit offer when its new version was released in public beta for Claude Enterprise customers on October 21, 2026. Anthropic said organizations receive $25,000 in free usage credits each month, for two months. The offer applies to usage through December 31, 2026, and the full terms are in the Help Center.